**Q: My understanding is that the gaps skill in the regulatory-legal plugin only lists things, with no options to pass. Is that so?**

No, it does more than list. The `gaps` skill in the Regulatory Counsel plugin (regulatory-legal, from Anthropic's claude-for-legal repository) is meant for users who ask "what gaps are open", "gap tracker" or "remediation status", and also for users who want to close or risk-accept a tracked gap. It takes an optional argument, declared this way:

```
argument-hint: "[optional: --close GAP-ID | --accept GAP-ID]"
```

Pass `--close GAP-ID` to close a gap, or `--accept GAP-ID` to risk-accept one. `GAP-ID` stands for the identifier of the tracked gap. Because the argument is optional, the skill also runs with neither flag.